Hiroshi, a data engineer, has inherited a folder holding several copies of a list that his platform obtained through the Claude API for a particular policy. He wants to see which versions exist and which one is the latest.

The list is an eligibility list, and the beta User Profiles API keeps it in versions. The List Eligibility Lists endpoint returns them:

```
GET /v1/user_profiles/eligibility_lists
```

The `policy` parameter names the eligibility list whose versions are wanted. The versions come back newest first, so the first entry is the latest one.

Access is limited: only platforms that Anthropic has approved for this can call the endpoint. Before building anything on it, Hiroshi confirms with his team that their platform has that approval.